**C# dev here. Which property on a Claude Managed Agents tool call tells me it needs my answer? `evaluated_permission` doesn't resolve.**

Use `EvaluatedPermission`, which is how the C# and Go SDKs spell the `evaluated_permission` field. The Java and PHP SDKs call it `evaluatedPermission`, with a lowercase first letter. Whatever the spelling, a value of `ask` marks a tool call for your client to answer with a `user.tool_confirmation` event. For a subagent's calls in the Managed Agents beta, check the value when the call's own event arrives on the primary stream and answer at that point. Confirming a call before its event has arrived can return a 400 error.